**Webhook delivery in the MCP Events extension**

Webhook delivery is one of three delivery modes, alongside poll and push, in SEP-3415, the Events extension for the Model Context Protocol (created 2026-10-05, status Final). In this mode the client provides a callback URL and the MCP server POSTs events to it. It is intended for remote MCP servers where holding a long-lived push connection open, or polling frequently, is impractical.